One deletion comes first and happens whenever the Secret exists; another comes fourth and depends on whether a new connect token was stored. That is the order for Helm Secrets when cleaning up after a wrong Claude Enterprise MCP tunnel domain or ID. The fourth-step deletion removes the superseded connect token Secret. The first-step deletion, paired with revoking the setup tokens, removes `tunnel-setup`. Neither touches the `mcp-tunnel` Secret.